A self-hosted Claude Managed Agents server on Docker Compose can end up making model calls with a base URL, API key, or auth token that happened to be set in your terminal. Compose hands those terminal values to the server. To prevent it, prepare the terminal ahead of any Compose command in a rollback or an idle cleanup change by running `unset ANTHROPIC_BASE_URL ANTHROPIC_API_KEY ANTHROPIC_AUTH_TOKEN`.